An estate agent moving to a new branch needs a different number, a different calling plan, an updated profile, and a change to who shares access to his line. The agency's developer wonders whether one Zoom permission is listed for all of these changes.

In the Zoom plugin's classic OAuth scopes reference (anthropics/knowledge-work-plugins, partner-built/zoom-plugin), the scope `phone:write` lists them all. For numbers there are "Assign a phone number to a user" and "Unassign a phone number". Calling plans have "Assign calling plan to a user", "Update user's calling plan" and "Unassign user's calling plan". Profiles are handled by "Update a user's profile" and "Update a user's profile settings". Shared access has "Add a user's shared access setting", "Update a user's shared access setting" and "Delete a user's shared access setting". A scope is the permission an app requests, and this one reads "View and manage your phone information".